Setting up an Elastic ML anomaly detection job on an index or a data stream is one task the Elastic plugin for Claude has a skill for. The same skill covers configuring jobs and datafeeds as well as opening, starting or stopping them, and it does this work through the API. That skill, which creates and manages the jobs, is named elasticsearch-anomaly-detection.